**Q: Total beginner here. I cloned Anthropic's cookbook repo to learn Claude Skills and there are three notebooks. Which one first, and what's in it?**

Start with Notebook 1, "Introduction to Skills," at `notebooks/01_skills_introduction.ipynb` inside the `skills/` folder of anthropics/claude-cookbooks. The Claude Skills Cookbook's quick start ends by telling you to open that file and follow along. It teaches the fundamentals of Claude's Skills feature, meaning the packages of instructions, code and resources that Claude loads for specific tasks, through quick-start examples. You will go through the Skills architecture, set up the API with beta headers, create your first Excel spreadsheet, generate PowerPoint presentations and export to PDF format.